Claude Managed Agents sessions disregard user profile IDs, the `uprof_` values that attribute Claude requests to individual end customers. Supplying an ID for a session therefore doesn't attribute it. The **Logs** page in the Claude Console, where a Messages API request shows its ID as **User profile**, offers no view of this traffic either, because it doesn't list Claude Managed Agents requests.